The old CA, in a Claude Enterprise MCP tunnel that switched to a certificate authority (CA) that setup added, is the unrevoked entry under **Certificates** that is absent from your list of CAs in use. An Owner revokes it through the "Revoke an unused certificate" procedure, and only after the tool call test passes. Requests fail immediately on any install that still uses a revoked CA, until an Owner adds it again or you replace it. Research preview tunnels need release 3.0.0 or later.